Very large command output is less of a problem in Claude Code than medium-sized output. Once a command prints more than 30,000 characters, the text goes to a file, and the conversation receives just a brief preview plus the path. Smaller output gets no such treatment: 400 lines from a test runner listing each passing test fit below the cutoff, land in the conversation in full, and are carried through all later turns. The cutoff itself can be adjusted with `BASH_MAX_OUTPUT_LENGTH`.